**`session.status_idle`**

`session.status_idle` is the event a Claude Managed Agents session emits any time it is waiting for input. That covers two situations: the end of a turn, and a custom tool call that needs a response (the `requires_action` case). The event type alone therefore does not mean the agent is done. `stop_reason.type` tells the cases apart, and an event loop should exit on idle only when its value is `end_turn`. In Python, with `stream` as the session's open event stream:

```python
for ev in stream:
    match ev.type:
        case "session.status_idle" if ev.stop_reason and ev.stop_reason.type == "end_turn":
            break
        case "session.status_terminated":
            break
```